New hires at a media company keep messaging Sofia, who operates the company's Claude apps gateway, to ask which account to sign in with. She would like her answer to appear at the moment they sign in.

The Claude apps gateway gained an optional `login_notice` setting in Claude Code 2.1.319. It holds a message defined by the operator, the person or team running the gateway, and shows it in two places: on the gateway's browser verification page and on Claude Code's sign-in screen.

Sofia puts a short note in `login_notice` telling people to use their work account and naming the chat channel for help. Developers see it in the browser and in Claude Code. The setting is optional, so operators with nothing to say can leave it out.